A statistics graduate student wears a blood sugar sensor and wants to know what he can pull into a Claude chat: the readings themselves, the sudden rises, a summary, or months of history. He would rather see precise names than a general promise.

The Levels connector brings data from Levels, a service that connects a continuous glucose monitor, food logs and lab results, into Claude. Its tools for glucose and related data include these six:

```
get_glucose_readings
get_glucose_spikes
get_glucose_summary
get_day_stats
get_trends
get_zones
```

The Levels listing in the Claude marketplace describes the viewable data as daily stats, glucose readings and spikes, Zones, and long-range trends of up to 12 months. The student can ask about this data in plain language, whether his interest is one afternoon's spike or a trend across several months.